**Q: My understanding is that the `/demand-draft` skill in Anthropic's litigation-legal plugin rules on whether a demand is material, and that ruling is what gets recorded. Correct?**

No. Deciding materiality is on the skill's list of things it does not do. Its heuristic, a rule of thumb for whether a demand warrants a tracked matter, offers only a default, and the user's call is the record. The skill, part of the claude-for-legal GitHub repository, tells Claude to present the result, a one-sentence reason and a yes/no default in this form:

> Materiality heuristic: [result]. [One-sentence reason.]
> Create a tracked matter in `~/.claude/plugins/config/claude-for-legal/litigation-legal/matters/_log.yaml`? (default: [yes/no])

You can accept that default or answer the other way.